**When HTTP headers and the MCP request body disagree**

Three header problems lead a Model Context Protocol (MCP) server on version 2026-07-28 to the same rejection: a header value differs from the corresponding value in the request body, a required header is missing, or a required header is malformed. Over HTTP, the server MUST answer with status `400 Bad Request`. The error code is `-32020`, which the schema names `HEADER_MISMATCH` and delivers in a `HeaderMismatchError`.